Inheriting a veterinary clinic's appointment assistant, a contractor finds old prompts, a newer model in the configuration and no notes. She needs a reading order that gets her up to speed.

Anthropic's "Prompting best practices" is the prompt engineering reference for current Claude models, including Claude 4.6 and later models and Claude Haiku 4.5. It has three parts:

1. **Model-specific guidance** explains where a single model behaves differently and what to change in the prompt.
2. **General techniques** cover general principles, output and formatting, tool use, thinking, agentic systems and capability-specific tips.
3. **Migration considerations** explain what to change in prompts written for earlier generations.

She starts with the guide for the configured model, continues with the general techniques, and uses the migration part for the inherited prompts. API changes between models are covered separately, in the migration guides.